**Wyatt (Claude marketplace plugin)**

Wyatt is a plugin that appears in the Claude marketplace on claude.com, where its listing carries the label "Anthropic verified". According to that listing, the plugin connects Claude to the user's own Wyatt workspace. Once connected, Claude can work with four kinds of things held there: documents, tasks, context, and background agents. The listing's address is claude.com/marketplace/plugins/wyatt.